A restaurant owner tells an interviewer from a point-of-sale company that she badly wants a custom report builder. Later in the same session, her walk through a normal week shows that she never opens the report filters she already has. The product lead reading the notes wonders whether to log this as demand.

The synthesize-research skill in Anthropic's product-management plugin treats behavioral observations as stronger evidence than stated preferences, because what people do often differs from what they say they want. When a participant says "I want feature X" but their workflow shows they never use similar features, the skill tells Claude to note the contradiction. It also tells Claude to look for revealed preferences, the ones shown through actual behavior. The synthesis would record her request alongside her unused filters, with the behavior weighing more.